**Responses that stop early stay out of the history**

A response that hits its token limit is one example of a response that stopped early. A loop for Claude's async tools on the Messages API, where slow calls run in the background, exits at that point and does not save the response in `messages`. Anthropic's Python version prints `Claude stopped early: max_tokens` in this case, and the remedy is a higher `max_tokens`. The same exit applies to every reason other than calling tools or ending the turn. The loop detects it by comparing `stop_reason` against `tool_use` and `end_turn`.